Claude Fable 5.2 uses one ID on most platforms:

```python
model = "claude-fable-5-2"
```

The value in this Python line works on the Claude API (open to all customers), Claude Platform on AWS, Claude Models on Google Cloud (Anthropic managed), Claude Models on Google Cloud (Google managed), and Claude in Microsoft Foundry, where the model runs on Anthropic infrastructure. Amazon Bedrock also offers Claude Fable 5.2, but there you use an inference profile ID such as `global.anthropic.claude-fable-5-2`.